**Our parent org hasn't enabled the Compliance API, but our linked Console org has it through Enterprise Frontier Safeguards. What can I actually call?**

Four feature areas work while the Claude Enterprise parent organization's Compliance API is off:

| Feature | Endpoints |
| --- | --- |
| Activity Feed, including Access Transparency events | `GET /v1/compliance/activities` |
| Transparency log | Those under `/v1/compliance/transparency_log/` |
| Safety Cases and Safety Notices | Those under `/v1/compliance/review/cases` and `/v1/compliance/review/notices` |
| Flagged messages | `GET /v1/compliance/review/items/{item_id}` |

Each of them accepts only a credential restricted to your own Claude Console organization. A Console Admin API key created after you accepted the terms has that restriction, although reading a flagged message takes an access token instead of a key. Any Compliance API endpoint missing from the table returns an error.